**Letter to a new teammate: what one row in the local session list represents**

Welcome aboard. You will be working with `GET /v1/compliance/apps/sessions/local`, the Compliance API list of sessions that our Claude Enterprise users run on their own machines, so it helps to know what a row stands for.

A row matches one client session ID. It does not match a task or a working day. If a Claude Code user clears the context, or opens a fresh conversation, the next activity lands in a new record. The Claude Science desktop app adds two twists. A conversation that carries on across some app updates is listed as two sessions, and the app's background work can get rows of its own: naming the conversation, for instance, and on newer versions the reviewer and delegation tracks. Older versions place some of that work inside the conversation's transcript as extra messages. None of this is a bug.

Underneath, a session is the series of inference calls (Claude API requests) that the client made, and a row exists only when at least one call was captured. Anything that finished before capture started for the organization is absent. A listed session may still have messages marked unavailable, for example when Anthropic's data-handling policies withhold the content.

Please do not read `created_at` as the moment the user began. It is the UTC time of the earliest call still retained. For a session already under way when capture started, that means the first captured call, and the value moves forward as old calls expire. When you walk the list again later, match rows on `id`. Store that `id` as an opaque string, since its format might change without notice.